Self-hosted Claude Managed Agents sessions can be started without a poller on the host. Five demos in Anthropic's claude-quickstarts repository rely on a handler that the developer deploys: it checks an incoming webhook, empties the environment's work queue by claiming sessions, and launches a sandbox for each claimed session on a provider's compute. The event that triggers this handler, sent by Anthropic, is `session.status_run_started`.